Staff at a veterinary clinic chain open old Claude projects one by one and clear the conversations by hand so that a removal script will succeed. The developer wants the script to do that step itself.

For a classic project (`is_coordinated` is `false`), Claude Platform's Compliance API returns a 409 on delete while chats are attached. The script can clear them in order. It first collects user IDs through List organization users, because the `project_ids[]` filter requires at least one `user_ids[]` value and cannot be sent alone. It then makes these calls:

```http
GET /v1/compliance/apps/chats?user_ids[]={user_id}&project_ids[]={project_id}
DELETE /v1/compliance/apps/chats/{claude_chat_id}
DELETE /v1/compliance/apps/projects/{project_id}
```

The first call lists the project's chats, the second runs once for each chat found, and the third repeats the project delete that was refused earlier.